# Q&A: Zoom meeting webhooks and REST calls in the Zoom plugin's "Meeting Details with Event Subscription" guide

The Zoom plugin is a partner-built Claude plugin in the anthropics/knowledge-work-plugins GitHub repository. Its "Meeting Details with Event Subscription" guide describes fetching meeting information through Zoom's REST API and then receiving updates through webhooks, which are HTTP requests that Zoom sends to your endpoint when something happens.

### Which meeting events does the Zoom plugin's guide cover?

The event reference in "Meeting Details with Event Subscription", a use case in the partner-built Zoom plugin in the anthropics/knowledge-work-plugins GitHub repository, lists six webhook events. They form three pairs. Two mark the life of the meeting: `meeting.started` and `meeting.ended`. Two follow attendance: `meeting.participant_joined` and `meeting.participant_left`. The last two follow screen sharing: `meeting.sharing_started` and `meeting.sharing_ended`. The guide's complete Express example has switch cases for only the first four, although it appends every verified event to the meeting's `events` array.

### I assumed the "meeting started" notification and the "meeting ended" one carry the same data, just with different timestamps. Is that so?

No, the key fields that the Zoom plugin's event reference lists differ, and `id` is the only one the two events share. `meeting.started` fires when the host starts the meeting, and its key payload fields are `id`, `topic`, `host_id` and `start_time`. `meeting.ended` fires when the meeting ends, and its key fields are `id`, `end_time` and `duration`. The plugin's sample handler reads some of them like this:

```javascript
case 'meeting.started':
  meeting.actual_start_time = payload.object.start_time;
  break;
case 'meeting.ended':
  meeting.end_time = payload.object.end_time;
  meeting.actual_duration = payload.object.duration;
  break;
```

### I'm new to this and want to build a little attendance tracker for Zoom calls. What do I get told when someone comes in or drops off?

Two webhook events in the Zoom plugin's meeting event reference cover attendance. When a user joins, `meeting.participant_joined` fires with the key fields `participant.user_id`, `participant.user_name` and `participant.join_time`. When a user leaves, `meeting.participant_left` fires with `participant.user_id` and `participant.leave_time`. Since `participant.user_id` is listed for both events, it can link a departure to the earlier arrival, which is how the plugin's sample handler finds the stored participant:

```javascript
const p = meeting.participants.find(
  p => p.user_id === payload.object.participant.user_id
);
if (p) {
  p.status = 'left';
  p.leave_time = payload.object.participant.leave_time;
}
```

### Am I right that Zoom has separate webhook events for a screen share starting and stopping?

Yes. The Zoom plugin's meeting event reference lists one event for each moment. `meeting.sharing_started` fires when a screen share begins, and its key payload fields are `participant` and `sharing_details`. `meeting.sharing_ended` fires when the screen share ends, and the only key field listed for it is `participant`. So `sharing_details` appears among the key fields of the start event alone, while `participant` appears for both. These two are among the six meeting events that the reference lists.

### Getting 404s on GET /meetings and sometimes 401s from the Zoom API. Causes?

The error table in the Zoom plugin's "Meeting Details with Event Subscription" guide treats these as two separate problems. A 404 on GET /meetings comes from an invalid meeting ID, and the fix is to verify that the meeting ID exists. A 401 on an API call comes from an expired token, and the fix is to refresh the access token. Both values appear in the guide's sample request, the ID in the URL and the token in the header:

```javascript
const response = await axios.get(
  `https://api.zoom.us/v2/meetings/${meetingId}`,
  { headers: { 'Authorization': `Bearer ${token}` } }
);
```

### My endpoint keeps rejecting Zoom's webhook calls because the signature doesn't match. I've been staring at it all afternoon. Where should I look?

Start with the secret. The Zoom plugin's meeting-details-with-events guide attributes an invalid webhook signature to either a wrong secret or a modified payload, and its solution is to verify that WEBHOOK_SECRET matches the app configuration. The guide's sample check shows why both causes matter, because the expected signature is computed from the secret and the request body together. In that code the secret is read from `ZOOM_WEBHOOK_SECRET`:

```javascript
const payload = `v0:${timestamp}:${JSON.stringify(req.body)}`;
const expected = `v0=${crypto
  .createHmac('sha256', process.env.ZOOM_WEBHOOK_SECRET)
  .update(payload)
  .digest('hex')}`;
```

The result is compared with the `x-zm-signature` header.

### No meeting events are reaching my server. That means my OAuth token expired, right?

That is not the cause the Zoom plugin's meeting-details-with-events guide gives. Its error table ties missing events to a subscription that is not active, and the solution is to check Event Subscriptions in the Zoom Marketplace. An expired token has a different symptom in the same table, a 401 on an API call. Event subscriptions are the one-time setup step in the guide's flow, and the prerequisites include having them configured for meeting events, so confirm in the Marketplace that yours is active.

### How many times does the Zoom plugin's sample retry wrapper try, and on which errors?

By default it makes up to three attempts. The Zoom plugin's sample function `getMeetingWithRetry(meetingId, maxRetries = 3)` calls `getMeetingDetails`, the helper that fetches a meeting from Zoom's REST API, inside a loop. An HTTP 429 leads to a retry, and so does an HTTP 401 as long as attempts remain. Any other error, a 404 for example, is rethrown straight away. The outline is:

```javascript
async function getMeetingWithRetry(meetingId, maxRetries = 3) {
  for (let attempt = 1; attempt <= maxRetries; attempt++) {
    try {
      return await getMeetingDetails(meetingId);
    } catch (error) {
      // 429 and 401 branches continue the loop
      throw error;
    }
  }
}
```

### I read that the sample handles rate limits and expired tokens differently: it waits for one and refreshes for the other. Correct?

Correct. In the Zoom plugin's `getMeetingWithRetry` function, an HTTP 429 rate-limit response makes the code wait for the number of seconds in the `retry-after` header, or 1 second if the header is absent, and then try again. An HTTP 401 triggers `refreshAccessToken()` and a retry, but only while the attempt number is below `maxRetries`. A 401 on the final attempt is thrown.

```javascript
if (error.response?.status === 429) {
  const retryAfter = error.response.headers['retry-after'] || 1;
  await new Promise(r => setTimeout(r, retryAfter * 1000));
  continue;
}
if (error.response?.status === 401 && attempt < maxRetries) {
  await refreshAccessToken();
  continue;
}
```

### If webhooks tell me what happens in a meeting, why call the REST API at all, and when should I do it?

The Zoom plugin's meeting-details-with-events guide recommends fetching meeting details first so that your integration has context before events arrive. In its flow, a call to `GET /meetings/{meetingId}` supplies information to store, such as the topic, host, settings and `join_url`. The sample dashboard creates only a minimal record, marked `webhook_only`, for a meeting that was not fetched in advance. The guide also recommends implementing retry logic around these requests, on the grounds that REST API calls may fail transiently.

### Each Zoom event arrives exactly once, so I can just append to my list every time, can't I?

Don't count on that. The Zoom plugin's meeting-details-with-events guide warns that webhooks may be delivered multiple times, and for that reason it recommends handling events idempotently. Idempotent handling means that processing the same event twice leaves your data in the same state as processing it once. Take `meeting.participant_joined`: a handler that appends a participant on every delivery would record one person twice if that event were delivered again, which would inflate an attendance count.

### We run a weekly recurring standup on Zoom. Which identifier should I key my records on?

Use the meeting UUID. Among its best practices, the Zoom plugin's "Meeting Details with Event Subscription" guide says to track meetings by UUID because it is more reliable than the meeting ID for recurring meetings, and a weekly standup is that case. Be aware when adapting the guide's complete Express example that it keys its in-memory `meetings` map on the meeting ID, taken from `String(payload.object.id)`, so following the UUID recommendation means changing that key in your own code.

### As an experienced backend dev this feels odd, but a colleague says to send Zoom a 200 even when my handler fails. Is that really the advice?

Your colleague has it right. The Zoom plugin's meeting-details-with-events guide recommends returning HTTP 200 to Zoom webhooks even on processing errors, and the stated purpose is to prevent retries. The same list of best practices recommends storing events for audit, logging all of them for debugging and compliance. In the guide's sample handler, a request with an invalid signature still receives a 401, while a verified event is logged before any state is updated:

```javascript
meeting.events.push({
  type: event,
  timestamp: new Date().toISOString(),
  data: payload
});
```

### I've got meeting details and events working. What does the Zoom plugin suggest for recordings, scheduling or live media?

The Zoom plugin's "Meeting Details with Event Subscription" guide links to three related use cases. Recording & Transcription (`recording-transcription.md`) covers downloading recordings after a meeting ends. Meeting Automation (`meeting-automation.md`) deals with creating and managing meetings programmatically. Real-Time Media Streams (`real-time-media-streams.md`) is about accessing live audio and video during a meeting. Timing helps in choosing between the two media options: Real-Time Media Streams applies while the meeting is running, and Recording & Transcription applies once it is over.